**What happens to nested settings I leave out, say inside `workflows`, when updating an agent's multiagent config?**

For a Claude Managed Agents (beta) agent, the result turns on the type of the `multiagent` block. When the stored block and your update are both `multiagent_20261001`, an omitted setting holds its stored value. That applies at the top level of the block and also one level down, inside `subagents` or `workflows`. One caveat: sending a setting with a new `type`, such as `{"type": "disabled"}`, replaces that setting, and the fields it omits take their defaults.

When `coordinator` is the type of either the stored block or the update, nothing is carried over. The update replaces the whole block, and each setting you left out goes to its default.